**Q: Python, Managed Agents. How do I make a cloud environment with limited networking that still allows package managers and MCP servers?**

Call `client.beta.environments.create` in the Anthropic Python SDK with a `name` and a `config`. Set the config's `type` to `"cloud"`, set the networking `type` to `"limited"`, and turn on the two allow flags:

```python
import anthropic

client = anthropic.Anthropic()

environment = client.beta.environments.create(
    name="my-dev-env",
    config={
        "type": "cloud",
        "networking": {"type": "limited", "allow_package_managers": True, "allow_mcp_servers": True},
    },
)
print(environment.id)  # env_...
```

The returned `environment.id` begins with the prefix `env_`. Keep it, since you pass it as `environment_id` when you start a session with `client.beta.sessions.create`. Note that `allow_package_managers` and `allow_mcp_servers` go inside `networking`.